**Recipe: overnight translations at half price with Claude Opus 5.6 (Java SDK)**

*Use this when* a list of phrases needs translating and nobody is waiting on the answers. The Claude Message Batches API (`POST /v1/messages/batches`) runs Messages API requests asynchronously and charges 50% of standard prices. In Java its operations hang off `client.messages().batches()`.

*Check the quantity first.* A batch is capped at 100,000 requests or 256 MB, and a longer list is divided across batches.

*Steps.*

1. Describe each request with `BatchCreateParams.Request.Params.builder()`. It offers the methods known from the `MessageCreateParams` builder: `.model()`, `.maxTokens()`, `.addUserMessage()` and `.addTool()`.
2. Submit with `create(...)`, which returns a `MessageBatch` from `com.anthropic.models.messages.batches`.
3. Record `batch.id()`. Both `retrieve(...)` and `resultsStreaming(...)` take it as their argument.
4. Poll until `batch.processingStatus()` equals `MessageBatch.ProcessingStatus.ENDED`.

```java
import com.anthropic.models.messages.batches.BatchCreateParams;
import com.anthropic.models.messages.batches.MessageBatch;

MessageBatch batch = client.messages().batches().create(BatchCreateParams.builder()
    .addRequest(BatchCreateParams.Request.builder()
        .customId("phrase-0001")
        .params(BatchCreateParams.Request.Params.builder()
            .model("claude-opus-5-6")
            .maxTokens(16000L)
            .addUserMessage("Translate into Portuguese: Your order has shipped")
            .build())
        .build())
    .build());
System.out.println(batch.id() + " " + batch.processingStatus());

while (!batch.processingStatus().equals(MessageBatch.ProcessingStatus.ENDED)) {
    Thread.sleep(60_000);
    batch = client.messages().batches().retrieve(batch.id());
}
System.out.println("Succeeded: " + batch.requestCounts().succeeded());
```

*Notes.* Each pass through the loop waits 60 seconds and then overwrites `batch` with the state that `retrieve` returns. The final line prints how many requests succeeded, a number to compare with the count of phrases submitted. More phrases are added with further `.addRequest(...)` calls, each with its own custom ID.